`SendFeedback` was a built-in Claude Code tool, and it was removed on December 7, 2026. Before that date, its job was to draft feedback reports. The tool produced the draft, and you then reviewed the report and sent it. Because of the removal, `SendFeedback` is no longer one of the tools that Claude can call in Claude Code.